FDA warning and untitled letters, CRLs, 483s and inspections, and recalls sit in one collection alongside orphan designations, advisory committees, clinical trials, DailyMed labels, the CFR and the Federal Register. The same collection holds FDA guidance, product-specific guidance included, and approvals of drugs, biologics and devices from Drugs@FDA, the Purple Book, the Orange Book, 510(k)/De Novo and PMA. This is the FDA coverage that the Claude Marketplace listing for the Rhizome AI plugin states for its datasets.